**Query params for `GET /v1/organizations/invites`? All of them, please.**

There are six, and none is required. The Claude API's List Invites endpoint divides them into two groups.

Pagination:
- `after_id`: an object ID used as a cursor, returning the page right after that object
- `before_id`: an object ID used as a cursor, returning the page right before that object
- `limit`: how many items come back per page

Filtering:
- `email`: the address the invite was sent to
- `roles[]`: one or more values to match against the invite's `role`
- `statuses[]`: one or more of `"accepted"`, `"expired"` and `"pending"`

The square brackets are part of the names `roles[]` and `statuses[]`. Both of those filters can be repeated in a single request.